**Finding when a Claude Code agent was unassigned from Slack**

A Claude Code agent can be assigned to one Slack channel or to a whole workspace. Removing that assignment leaves a record in the Compliance API activity feed (`GET /v1/compliance/activities`). To tell the two scopes apart, check `slack_channel_id`: a value such as "C01ABC..." means one channel was unassigned, while an empty value means the assignment had spanned the entire workspace. The workspace appears in `slack_team_id` (for example "T01ABC...") and the agent in `agent_id` (for example "cagt_01HX..."). The activity type that carries these fields is `ccr_agent_slack_binding_deleted`.